**`BetaAbstractBrowserToolset20260801`**

`BetaAbstractBrowserToolset20260801` is the base class for writing your own driver for the browser toolset, which is in beta in Anthropic's Python and TypeScript SDKs. A driver is the code that operates the browser for Claude's browser use tool. You subclass this class and override the members (actions such as `navigate` or `screenshot`) that your browser supports. The SDK sends every unimplemented member to the API as disabled. Should Claude call one regardless, the SDK answers with an error and the run keeps going. Overriding `execute` changes which members are sent as disabled.